**When an IP Allowlist error's details add no further fields**

A caller handling errors from the Claude API's beta IP Allowlist will find a single field, `error_code`, in the details object of four of them. No range, count or address accompanies the code in these cases. One example shows the whole shape:

```
BetaIPAllowlistVersionMismatchErrorDetails
  error_code: "ip_allowlist_version_mismatch"
```

The four errors with such one-field details are `ip_allowlist_version_mismatch`, `ip_allowlist_changes_disabled`, `ip_allowlist_cannot_remove_last_range` and `ip_allowlist_busy`.